After abandoning a new signing authority and returning to the previous one, a florist network's developer wants the abandoned one removed. The main machine has been switched back, but nobody remembers whether the second machine was.

That uncertainty matters on a Claude Enterprise MCP tunnel. Once an install goes back to its old certificate authority (CA), a proxy might still serve a certificate from the new CA, and that includes a proxy on an added host. Revoking a CA makes requests fail immediately wherever it is still used.

The developer has two options before any revocation. One is to add the new CA's fingerprint to the list of CAs in use, so that the Owner who compares the list with **Certificates** leaves it alone. The other is to finish going back to the old CA on each host first. A research preview tunnel needs release 3.0.0 or later for these steps.